Aisha is a contract data engineer whose engagement with a retailer ends on Friday, when her account will be removed from the retailer's GitHub repository. For two months she has discussed that code in a Claude project, and she wants to know what the project will look like on Monday.

With Claude's GitHub integration, losing access to a repository means she can no longer view its contents in any project where it was previously added. The repository preview is removed from the project. The conversation history, however, is maintained, so her earlier exchanges with Claude about the pipeline design remain there to reread. If she still has questions that depend on seeing the repository's files in the project, she should ask them before Friday, while her access lasts.